# Questions and Answers on Tunnels and Refusals in srt-proxy

`srt-proxy` is the standalone HTTP proxy of Anthropic's Sandbox Runtime. An external process, the decider, approves requests, and in proxy-only mode the proxy's own refusals carry a code in `X-Deny-Reason`.

**Can another local process connect to a decrypted tunnel?**
No. The proxy accepts only on the socket its host handed in. A tunnel's TLS runs in-process on the tunnel's own socket, and the decrypted connection goes to an HTTP server that never listens, so the decider, credentials and TLS state stay out of reach.

**What happens to a CONNECT that would not be TLS-terminated?**
It gets 403 `opaque_tunnel`. When more terminated tunnels than the limit are open, the answer is 503 `too_many_tunnels`.

**Which methods are refused without asking the decider?**
`TRACE` and `TRACK` get 405 `method_refused`, both on plain HTTP and inside a terminated tunnel.

**How do 400 and 421 differ?**
`bad_request` (400) covers a request the decider cannot be asked about, a malformed target, HTTP/1.1 without Host, or a head past 2 MiB. `misdirected` (421) means the Host header, TLS server name or absolute-form authority does not name the target, or the server name was unreadable.

**Can a decider's answer other than a deny still end in 403?**
Yes. `plaintext_header_set` follows an allow with header sets on plain HTTP while `--plaintext-header-set` is off. `bodyless_method_body` follows a request for the body of a `GET`, `HEAD` or `OPTIONS` that has one.

**Which codes involve `--parent-proxy`?**
`parent_refused` (403) means the parent answered the CONNECT with 407 or a 403 other than `403 unlisted`. `parent_unavailable` (502) means the tunnel otherwise failed to open or failed before a response, and the request may have been sent. `tunnel_required` (403) marks any request sent without a CONNECT.